Laura writes technical manuals and uses Claude Code to generate long reference files in one go. She had been splitting each request into small parts out of worry about how much a single response could hold, and she wants to know the actual limits for her model.

Claude Code 2.1.77 (March 17, 2026) raised them. The release increased the default maximum output token limit for Claude Opus 4.6 to 64k tokens. It also increased the upper bound to 128k tokens for two models, Opus 4.6 and Sonnet 4.6.

The two numbers mean different things: 64k was the new default and was stated for Opus 4.6 only, while 128k was the ceiling for both models. Laura works with Opus 4.6, so updating to 2.1.77 gave her the 64k default.